**I set up fallback on the Claude API expecting it to cover overloads and rate limits, but my 529s and 429s still come straight through. Did I misconfigure it?**

What you're seeing is expected. Fallback responds to safety classifier refusals (200 with `stop_reason: "refusal"`), and it isn't a general failover. These cases never trigger it:

- A rate limit, an overload, or a server error, returned as 429, 529, or 500.
- A rejection by input validation or copyright validation, returned as a 400 error.
- A reply in which Claude itself declines, which is a 200 response containing ordinary text.

The last case is easy to confuse with a refusal, but it's a regular text answer, so no other model gets tried.